**Viewer-side causes of empty live sections**

Live sections of a Claude Code artifact are the parts of the published claude.ai page that MCP connector calls fill. When they stay empty for a viewer in your organization, check two causes on the viewer's side. The viewer may not have connected the connector, in which case they add it at claude.ai/customize/connectors and reload the page. Or the viewer declined the permission ask, a denial that lasts for the rest of that page load; reloading brings the ask back. Connector calls need Claude Code v2.1.209 or later (Pro, Max, Ultra, Team, Enterprise).